Disk usage has been creeping upward on the hosts behind a video-captioning tool ever since its maintainers returned self-hosted Claude Managed Agents to an older release. Nobody has added users, so a leak looks like the culprit.

One documented cause fits the symptom. Idle cleanup is the process that deletes a session's `/workspace` files once the session has sat idle for a set time, and every rollback calls for switching it off: `dispatcher.retentionDays` goes to `0` on Kubernetes, and `CMA_SANDBOX_WORKSPACE_KEEP=0` does the job on Docker Compose. With cleanup off, idle sessions hold on to their files.

The maintainers should monitor free disk space for the whole period. Cleanup has to remain off while they run 0.17.x or earlier, and after a restore until the usual idle limit has elapsed, so re-enabling it early isn't a safe way to free space.